Agent versions in Claude Managed Agents change only for some kinds of iteration. An agent is a versioned configuration that includes the system prompt and tools, so changing the prompt or the tools is an agent update and creates a new version. An outcome rubric, used for the self-grading stop condition, works differently: sharpening it means editing the rubric and kicking off again, with no agent version bump.